Anthropic's built-in skills are available to all Claude users and cover common document work. They include enhanced Excel spreadsheet creation and manipulation, professional Word document creation, PowerPoint presentation generation, and PDF creation and processing. They depend on the "Code execution and file creation" setting. Once it is on, no explicit invocation is needed, because Claude determines from the request when each skill is relevant and applies it automatically.